"We take something that's super complex, and we try to make it seem very, very simple." That statement, quoted in an Anthropic case study, explains how one company pursues its stated aim of unlocking new economies and empowering every human who wants to create something. The speaker is Anton Osika, the CEO of Lovable, who says that this aim, and not code generation, is the business Lovable is in.